**Describe the outcome and let Claude plan**

Suppose several vendors need onboarding and the finished result is clear: contracts created, forms completed, the tracker spreadsheet current, and the new documents organized on the desktop. Stating that outcome is the recommended way to prompt. Claude works out the sequence of steps from it, and pieces of the workflow that don't depend on one another are run at the same time. This is how prompting works in Cowork, Claude's workspace for tasks across files and the browser.